**Resuming and configuring remote sessions from Claude Code**

A claude.ai subscriber who works with remote sessions may want to resume one or configure it from within Claude Code. Version 2.1.0 gave these subscribers a pair of slash commands for those tasks on January 7, 2026. The two commands that the release introduced are named `/teleport` and `/remote-env`.

```
/teleport
/remote-env
```